The Claude prompt cache is scoped per model. That scoping matters during a cost-reduction search, where moving between models is one of the levers being tested. It is one reason the cache health check, which includes confirming that `cache_read_input_tokens` is nonzero in responses, is run again after any model decision rather than assumed to still hold.